# A `SKILL.md` example with optional fields

This Agent Skills `SKILL.md` frontmatter for a skill named `pdf-processing` adds two optional fields, `license` and `metadata`, to the required `name` and `description`:

```markdown
---
name: pdf-processing
description: Extract PDF text, fill forms, merge files. Use when handling PDFs.
license: Apache-2.0
metadata:
  author: example-org
  version: "1.0"
---
```

The keys `author` and `version` are indented beneath `metadata` rather than placed at the top level. The version appears in quotes, as the string `"1.0"`.